**The `install-cli` skill in the Claude Security plugin**

The Claude Security plugin for Claude Code, published in the GitHub repository anthropics/claude-plugins-official, puts a team of agents to work as security researchers on a codebase. It is the in-session version of Claude Security, Anthropic's hosted product for vulnerability detection and patching. One of its skills, `install-cli`, handles a setup job: it writes the `claude-security` command to `~/.local/bin`, so that a user can run a scan by name from their shell.

A skill here is defined by a SKILL.md file, which opens with front matter (a block of fields between two `---` lines) and continues with instructions for Claude. The file at `plugins/claude-security/skills/install-cli/SKILL.md` begins this way:

```
---
name: install-cli
description: "Write the claude-security command to ~/.local/bin, to run a scan by name from your shell."
disable-model-invocation: true
---
```

The front matter has three fields. The first names the skill, the second states its purpose, and the third sets `disable-model-invocation` to `true`.

The instructions below the front matter are narrow. Claude is told to run a single Bash command, which calls the plugin's `cli.py` script with the `--install` flag:

```bash
python3 "${CLAUDE_PLUGIN_ROOT}/scripts/cli.py" --install
```

Claude is then to show the command's output as printed and do nothing else. The skill also covers the case in which Claude Code does not allow the call. Claude is told to report the refusal and to say that nothing was installed.